Nothing in an airline caterer's setup looks disposable, but two requests have just hit capacity: one to store another supplier secret, one to open another supplier host. The engineer would rather not delete anything.

Deleting an item first is one fix for either error in the Claude Tag API (beta, Claude Enterprise organizations only), and each error has its own alternative. For `credential_limit_exceeded`, where the Bundle holds as many credentials as it can, the alternative is to use another Bundle for the new credential. For `domain_limit_exceeded`, where the Bundle is full of domain entries (its allow and block rules for hosts), the alternative is to add the host to an existing entry. That entry must have the action, ports, methods, and paths that the engineer wants for the new host.